All encryption keys at a brewery-wholesale ordering company live in one central Google Cloud project, and resources are limited to a short list of locations. A developer adding a bucket for Claude's safety data in a fresh project asks whether those rules will interfere.

They can. The Terraform file for customer-owned storage in Enterprise Frontier Safeguards (EFS, beta), which keeps Sealed Safety Data in your own bucket, creates the bucket along with an `HSM` Cloud KMS key. Three organization policies must accommodate it:

- `constraints/gcp.restrictCmekCryptoKeyProjects` allows the bucket's project.
- `constraints/cloudkms.allowedProtectionLevels` allows `HSM`.
- `constraints/gcp.resourceLocations` allows the bucket's region, which is `us-east5` in the Claude Console's **Connect storage** dialog unless another is selected.

Here the developer adds the new project to the first policy, then confirms the other two before running the apply.